After every client call, an event planner named Odile rewatches recordings to pull out who promised what. She holds those calls on Zoom and wants the follow-up work to start from what was said.

On April 9, 2026, Zoom launched an MCP connector for Claude Cowork, a connector being the way Claude Cowork integrates with tools a team already uses. The Zoom connector delivers AI Companion meeting summaries and action items alongside transcripts and smart recordings. Teams can use those Zoom conversations to create agentic workflows in Cowork, so Odile's action items arrive there without her retyping them. To set it up, she opens Claude's settings, goes to the connector directory, and adds Zoom.